A tabletop game designer's tool has Claude simulate thousands of dice battles and save the outcomes to a file. When the designer later asks about one unit's win rate, the app makes Claude rerun the whole simulation, because the developer assumes that each request starts from nothing.

The Claude API's code execution tool runs in a container that can be reused across requests. The app extracts `container.id` from the response to the simulation request, stores it with the design session and passes it in subsequent requests. The reused container keeps its files, so the saved outcomes are there for the follow-up question.

Python variables are a narrower case: they carry over with programmatic tool calling, where Claude composes tool calls into a script that runs in the container. Containers persist for 30 days.